**Q: To keep routing simple, I'd like to push all customers through our EFS workspace. If a profile isn't marked, EFS just won't kick in for it, right?**

That's mistaken, and you must not route this way. Enterprise Frontier Safeguards (EFS) covers every request in a workspace where it's turned on, and the safety data from that workspace is held in your platform's bucket. For that reason, a customer without EFS must never be served through the EFS workspace. Send their requests through the workspace without EFS, carrying the ID of their unmarked user profile. A customer who is currently on EFS and needs to leave it is handled by the procedure for moving a customer's traffic off EFS.